**The 325 s limit and interrupts for self-hosted tool calls**

Two things can cancel a tool call in a self-hosted environment that serves managed-agents sessions through the beta helpers of the Anthropic TypeScript SDK: an interrupt and a limit of 325 s. Custom tools should therefore respond to cancellation rather than ignore it. The `run` function receives a context as its second argument, and the value to respect is `context?.signal`.

```ts
run: async (input, context) => {
  const signal = context?.signal;
  return await doLongTask(input, signal); // your own async function
},
```